droplinked is a plugin listed in the Claude marketplace on claude.com. Its listing says that it lets users discover and verify products across droplinked's merchant network, and it calls that network "KYB-attested". The plugin therefore has two jobs: finding products that merchants in the network offer, and verifying them. The listing page carries an "Add to Claude" link.